# Four mistaken assumptions about thinking on Claude Opus 5.5

**"Simple requests can run with thinking switched off."** On Claude Opus 5.5, adaptive thinking is always on and can't be turned off. What a developer controls is depth, through the effort parameter.

**"Thinking is sized with `budget_tokens`."** That setting belongs to extended thinking, the manual mode on earlier Claude models. Adaptive thinking follows a different arrangement: the model determines how much to think, and effort steers that decision. A developer who arrives from an earlier model should look to effort as the control on Claude Opus 5.5.

**"Omitting effort gives the same level on every model."** Defaults are set per model on the Claude API. Claude Opus 5.5 defaults to `medium`, as do Claude Opus 5.6, Claude Sonnet 5.6, and Claude Haiku 5.5. Claude Fable 5.2 defaults to `high`. An application that leaves effort unset and switches from Claude Opus 5.5 to Claude Fable 5.2 changes its effort level along with its model. Models that have no default value listed do not support the parameter at all.

**"Every current model is labeled always-on."** Claude Fable 5.2, Claude Opus 5.6, and Claude Sonnet 5.6 share the "Adaptive (always on)" label with Claude Opus 5.5. Claude Haiku 5.5 carries only "Adaptive".

| Model | Thinking | Default effort |
| :-- | :-- | :-- |
| Claude Fable 5.2 | Adaptive (always on) | `high` |
| Claude Opus 5.6 | Adaptive (always on) | `medium` |
| Claude Opus 5.5 | Adaptive (always on) | `medium` |
| Claude Sonnet 5.6 | Adaptive (always on) | `medium` |
| Claude Haiku 5.5 | Adaptive | `medium` |